A handler that receives word of a customer-managed encryption key failing or recovering has two jobs, in order. First it returns a `2xx` response to the Claude Platform organization webhook (beta). Then it tests the key named in `data.id`, using either an Admin API key or a token with the `org:admin` scope. The procedure is the same for `external_key.failed` and `external_key.recovered`, and the test is this request:

```
POST /v1/organizations/external_keys/{external_key_id}/validate
```